**Configuration reference: settings the stakeholder-summary skill reads**

The stakeholder-summary skill belongs to the commercial-legal plugin in Anthropic's claude-for-legal GitHub repository and writes short business summaries of completed contract reviews. The settings below decide which context it uses, where it saves output, and whom it writes for.

**`## Matter workspaces` (practice-level CLAUDE.md).** This heading holds the `Enabled` flag. In-house users have `✗` by default, and then skills run on practice-level context and the matter machinery is invisible. If workspaces are enabled and no matter is active, the skill has Claude ask which matter the summary is for. The user can answer by saying `practice-level` or by running:

```
/commercial-legal:matter-workspace switch <slug>
```

**`matter.md`.** Once workspaces are enabled, Claude is told to load this file for the active matter, as it supplies matter-specific context and overrides. Outputs are written to the matter's folder:

```
~/.claude/plugins/config/claude-for-legal/commercial-legal/matters/<matter-slug>/
```

**`Cross-matter context`.** Only when this is `on` may Claude read files belonging to another matter. Otherwise the skill says never to do so.

**`## House style`.** This heading records who reads stakeholder summaries and how long those summaries should be. It sits in the plugin's configuration file:

```
~/.claude/plugins/config/claude-for-legal/commercial-legal/CLAUDE.md
```

A team that has not specified these points gets three defaults: the reader is assumed to be procurement or a department head, the summary runs to two paragraphs at most, and it contains no legal terms of art. The skill also tells Claude to ask who a given summary is for whenever context does not make the audience obvious.